`claude-sonnet-4.6`, written with a dot, is a typo, and the Claude API responds to it with 404 Not Found (`not_found_error`). The valid model ID separates the 4 and the 6 with a hyphen.

Wrong:

```json
{ "model": "claude-sonnet-4.6" }
```

Correct:

```json
{ "model": "claude-sonnet-4-6" }
```

A 404 is not retryable, so the string in the `model` field has to be corrected before the call can work.